To tame an oversized instruction file, a mobile developer splits it into five smaller files and references each one from the main file with lines like `@docs/git-instructions.md`. The main file looks tidy, yet sessions still start with just as much context used up.

Those `@path` lines are imports in Claude Code's CLAUDE.md, the persistent instruction file read each session. Imports help with organization, but they don't lower the context cost, because imported files load together with the CLAUDE.md that imports them. The feature that does reduce the load is path-scoped rules, kept in `.claude/rules/`. A path-scoped rule loads only when Claude works with files that match it. She should move guidance that matters for just one part of the codebase, such as her Android build notes, into such a rule, and keep imports only for arranging material that every session needs.